A museum conservator has spent years refining how she writes up the condition of an incoming painting. Each time she asks Claude for help, she retypes the same procedure from memory, and she wants to set it down once and have it reused.

Agent Skills are meant for this. Anthropic introduced them as "a new way to build specialized agents using files and folders." A skill takes a person's or an organization's expertise, procedures and best practices and turns them into a reusable capability. According to Anthropic, Claude can then apply that capability automatically, every time.

For the conservator, this means capturing her method as a skill. She can describe what she wants and let Claude generate the folder, or she can write the folder herself with a SKILL.md file holding her instructions in Markdown.